One PHP client handles every Claude call in a veterinary clinic's scheduling app. Most calls run in the background, but one writes the confirmation text while a receptionist waits, and it should give up quickly. The developer's workaround is a second client object built only for that call.

The second client isn't needed. In the Claude API PHP SDK, `requestOptions:` is accepted on the `Client` constructor and also per request, on `create()` and the other methods. The impatient call can carry its own settings:

```php
use GuzzleHttp\Client as GuzzleClient;

$message = $client->messages->create(
    model: 'claude-opus-5-6',
    maxTokens: 1024,
    messages: [['role' => 'user', 'content' => 'Confirm a Tuesday checkup for Biscuit.']],
    requestOptions: [
        'transporter' => new GuzzleClient(['timeout' => 3.0]),
        'maxRetries' => 1,
    ],
);
```

The timeout sits on the Guzzle client, in seconds, because the SDK doesn't enforce a plain `'timeout'` option. For `createStream()`, the per-request key is `'streamingTransporter'` instead.